Where the server connects and who processes a model call are separate questions in self-hosted Claude Managed Agents. One deployment may connect to Microsoft Foundry while Anthropic still runs the model and handles each call. Another may connect to Anthropic directly, which happens only with the Claude API, the default. The choice that decides the connection is the inference provider: the configurable service that answers the server's model calls.